Event mapping, deduplication, consent and conversion attribution are among the things to check when reviewing a Quora Ads measurement setup, together with Quora Pixel and CAPI measurement itself. That review is the task Automations.app gives to `quora-ads-conversion-measurement`, a skill in its Quora Ads Optimizer plugin in the Claude marketplace.